A research software engineer, Adaeze, asks Claude in a Claude Desktop Code session to compare her project with a file kept elsewhere on her laptop. Claude tries a shell command that reads that outside location and pauses for her permission. Her session is in bypass permissions mode, so the pause surprises her.

Two settings together explain it. Her administrator turned on `blockReadsOutsideWorkingDirectories`, which restricts reads outside the session's working directories. Claude Code's `sandbox.autoAllowBashIfSandboxed` is off, which is its default. While both conditions hold, a sandboxed command that reads outside the working directories can ask for approval first, even in bypass permissions mode.

If Adaeze needs that path, she can re-open it in her own Claude Code settings with `sandbox.filesystem.allowRead` (shell commands) or `permissions.additionalDirectories` (file tools and shell commands). A settings file tracked in a git repository can't re-open a path.